An app developer wants his own code, with no Console clicks, to have Claude call a tool on a private server behind an Anthropic MCP tunnel. The `/create-docker-mcp-tunnel` command in the mcp-tunnels plugin shows the Messages API request:

```bash
curl https://api.anthropic.com/v1/messages \
  -H "Content-Type: application/json" \
  -H "x-api-key: $ANTHROPIC_API_KEY" \
  -H "anthropic-version: 2023-06-01" \
  -H "anthropic-beta: mcp-client-2025-11-20" \
  -d "{
    \"model\": \"claude-opus-4-7\",
    \"max_tokens\": 1024,
    \"mcp_servers\": [{\"type\": \"url\", \"name\": \"echo\", \"url\": \"https://echo.${TUNNEL_DOMAIN}/mcp\"}],
    \"tools\": [{\"type\": \"mcp_toolset\", \"mcp_server_name\": \"echo\"}],
    \"messages\": [{\"role\": \"user\", \"content\": \"call hello with name=tunnel\"}]
  }"
```

The request carries the header `anthropic-beta: mcp-client-2025-11-20`. Its `mcp_servers` entry, of type `url`, names the server `echo`, and the `mcp_toolset` entry in `tools` refers to it through `mcp_server_name`. The host is `<subdomain>.<tunnel-domain>`, and the path is whatever the upstream server serves, which is `/mcp` for FastMCP. He should use an API key for the workspace in which the tunnel was created.